**It would be handy to let another tool of my agent write files into the folder that the browser toolset uploads from. `BetaLocalFilePolicy` validates paths anyway, so is that safe?**

No. Let nothing the model can reach write to the upload roots. In the Anthropic Python SDK, `BetaLocalFilePolicy` checks a `file_upload` path against `upload_roots` only once, before your driver opens the file. Anything that can write to a root could change what sits at that path after the check and before the open, and no second check follows.

The risk is real for `browser_toolset_20260801` because the pages the model visits steer its actions, and `file_upload` lets a page read files from the browser host. Don't share the browser's filesystem with other tools the model can call, and keep the download directory outside every upload root.